A documentary filmmaker drafts a message to Claude: "Tell me about funders for my project." What he really wants is to see how the large, unlikely awards stack up against the modest, likely ones, and his draft never says so.

In a Claude.ai chat, the wording of the prompt shapes what Claude produces. Naming the tension directly is what gets a chart where the tradeoff is spatial, laid out as positions he can compare by eye, with every dimension visible at once. A phrase such as "long shots for big money versus safer bets" does that work. He should rewrite his message to ask Claude to show the tradeoffs in a way he can see, include that phrase, and ask it to flag any deadline coming up soon.